To bring live customer intelligence from Gainsight's Staircase AI into Claude, the Claude marketplace offers a dedicated plugin. The listing sums up its purpose in a six-word tagline, "Power AI Workflows with Customer Context," and describes the intelligence as live. In the marketplace, this plugin appears under the name Gainsight (Staircase AI), which pairs the company name, Gainsight, with the name of its product, Staircase AI.